**Making fine screen details legible**

When fine details on the screen need to be readable, the computer toolset in Claude's beta Messages API has a tool that enlarges them. It screenshots a rectangular area and then enlarges that cropped area until it fills the image budget. The reference puts it this way: "The crop is scaled up to fill the image budget so fine details become legible." The tool with this behavior is `zoom`.

```
input: BetaComputerZoomInput
name: "zoom"
toolset_name: "computer"
```